**Q:** I picked an old session with `/resume` in Claude Desktop over SSH, typed my first message, and got a card that only says "Something went wrong". Where's the actual reason?

**A:** Send it again. When a resume in a Claude Desktop SSH remote session lands on a card titled `Something went wrong`, trying once more is how you get the reason to show. A saved session that fails at its first message can also report the problem on a card titled `Couldn't start Claude Code on <host>`, where `<host>` is the remote machine's name. Once you have a specific message, from the card or from the text under **View details**, that wording is what you match to a fix.